Priya maintains a payments service and has told Claude Code to keep working until her integration tests pass. Claude started the slow test suite as a background shell command and ended its turn, but no verdict on her condition appeared. She wonders whether the checker broke.

It didn't. She is using `/goal`, which sets a completion condition that a model normally evaluates after every turn. There is one exception here: if a subagent or a background shell command is still running when a turn ends, Claude Code skips the evaluation for that turn. The condition is judged again at the end of the next turn that finishes with no background work running.

```text
/goal all tests in test/auth pass and the lint step is clean
```

With a goal like this one, a missing verdict during a background test run is expected. The goal stays set, and evaluation is only deferred.